**Q: How much time does call prep take sellers, according to Anthropic?**

It can take twice as long as the call. Anthropic's article "Building an AI-native revenue organization," dated September 15, 2026, says that getting ready can mean thirty minutes of prep for fifteen minutes of conversation. The reason it gives is that sellers gather account context before every call, and that context sits in multiple systems: the CRM (the customer relationship management system), email, call recordings and Slack. Anthropic presents the thirty-minute figure as something that can happen, not as a measured average, and it says individual reps can save time every day by handing call prep to Claude.